**Q: Auditing gaps in our launcher coverage. What happens with `--worktree --tmux` and with Claude in Chrome?**

Both are gaps, for the same reason. `CLAUDE_CODE_PROCESS_WRAPPER` puts your corporate launcher in front of processes that Claude Code's binary starts, and in these two cases another program does the starting.

When you combine `--worktree` with `--tmux`, Claude Code performs a relaunch whose pane is started by the terminal multiplexer. The native-messaging host that Claude in Chrome registers is started by the browser. Neither passes through the launcher.

Don't confuse the first case with agent team teammates in tmux panes. Claude Code starts those from its own binary, so the launcher covers them in v2.1.210 or later.